**Q: I've written style guides for years. Am I right that the Brand Voice plugin's annotated examples treat voice and tone as two separate things?**

That's correct. In before-after-examples.md, a reference file in the brand-voice-enforcement skill of Tribe AI's Brand Voice plugin for Claude Cowork, the annotations explain each rewrite along both lines. Voice is expressed as named attributes, such as Confident, Data-driven, Direct and Approachable. Tone is expressed as settings rated from low to high, and there are three of them: formality, energy and technical depth. The ratings shift with the content type. The cold outreach email is marked medium formality and low technical depth, for example, while the enterprise proposal executive summary is marked high on both. Those two rewrites share the voice attributes Confident, Data-driven and Direct.